Transcripts that stay stored until the developer deletes them are part of how sessions work in Claude Managed Agents (beta), where each session, meaning one running instance of an agent, is a stateful resource. On the question of zero data retention, abbreviated ZDR, the feature is classed as not eligible. Only one case falls outside that rule, namely Managed Agents that are self-hosted and covered by Legacy ZDR.